Plugins for Claude are an abstraction that lets developers bundle several components in one easily consumable distribution method. A plugin can contain skills (procedural knowledge for using tools), Model Context Protocol (MCP) servers (access to external tools and data), hooks, LSP servers and specialized subagents. Anthropic calls this approach "the best way to unify multiple context providers with minimal friction."